**An advisor call that has no result yet**

Sometimes a Claude API response contains a `server_tool_use` block named `advisor` without a matching `advisor_tool_result`. The executor model has requested a consultation through the advisor tool (beta header `advisor-tool-2026-03-01`), but the advisor model has not run; it does so on resumption of the turn. Provided that none of your own client tools has a `tool_use` block waiting for a result in that turn, the response signals this state with `stop_reason: "pause_turn"`.